**Leadership with and without a team: the themes of a guest lecture**

An individual contributor (IC) is an engineer on a different track from a manager, one without a team under them. The claude.com listing for the guest lecture "Back to Individual Contributor (IC)", scheduled for December 17, 2026, opens from a common assumption about these two tracks. Engineering leadership, it says, is commonly equated with managing people, and a bigger team is often seen as progress.

Against that background the listing presents its speaker, Ryan Law, as someone who took "a less common route". Law went from Head of Engineering at Grab back to an IC role, and he is billed as Senior Principal Software Engineer at the same company. This was not the first time he had changed between the two tracks.

Two of the lecture's announced topics bear directly on the link between leadership and team size. The first concerns AI agents: the session is to show how they let a senior IC scale their judgment through agents instead of headcount, and how that changes the dynamic between ICs and managers. The second concerns what good engineering leadership looks like "when code is cheap". Under that heading the listing names three questions: what to measure, how to review, and how to influence without a team under you.

The lecture is part of the Guest Lecture Series on Engineering Leadership, and the views expressed are the speaker's own and don't represent Anthropic.